How many times did the agent call the model while building one family tree? The developer of a genealogy app asks this after turning on OpenTelemetry tracing in the Anthropic SDK for TypeScript. Her traces show the requests that her server sent to a Claude Managed Agents session, with nothing about the steps in between.

That gap is expected. For Managed Agents, the SDK traces the requests that your code sends. The model requests that the agent makes within the session are covered by OpenTelemetry API tracing, and so are the tools that the API runs for the agent. Setting up API tracing gives her those spans, the records of individual operations.

With both kinds of tracing on, a request can seem to appear twice, because its SDK span and its API span have the same name. The span kind or `service.name` tells them apart.